**A conversation about credential paths in Claude Tag**

Two administrators at a Claude Enterprise organization were going through the Activity Feed, which records Claude Tag changes while the Compliance API is on.

"I changed `path_prefixes` on a Bundle credential through the Claude Tag API beta," the newer one said. "All I got was `ccr_agent_proxy_rule_updated`. I never touched a domain entry."

Her colleague explained that a proxy rule covers two things: a domain entry, or the hosts and paths that get a Bundle credential. A change to `path_prefixes` alone records only that rule event. Credentials' rule events have the same fields as those for domain entries, so she could read `hosts`, `ports`, `methods` and `action` in the usual way.

"Then where does it say what I changed?"

"It doesn't list differences," he said. "The created and updated rule events show the rule after the change. You work out the difference by setting the event beside the previous one with the same `rule_id`."

She did so and found no trace of her new prefix. He told her that this was expected, because no rule event holds the text of a path prefix or path pattern. For patterns, the event offers `path_pattern_count`, which is a number, so rewording a pattern on a domain entry is just as invisible in a comparison.

"How do I confirm that my prefix was saved correctly?"

"Read the credential. That gives you the current text."

She asked whether this worked for every credential in the Bundle. He pointed out one exception: the paths of a read-only credential appear only in claude.ai, so for such a credential she would have to look there.